Pointing a reader to the precise spot where a violated requirement is written takes five fields in the sample record: `source` for the kind of origin (a customer drawing), `document` for the file, `locator` for the page and feature, `characteristic` for what is controlled, and `stated_value` for the limit. Two of the fictional values are:

```yaml
locator: "p2, datum B, 4x mounting holes"
stated_value: "0.002 in max"
```

Beside them stands `requirement_not_locatable: false`. Together the five fields form the `requirement_cited` object in the sample nonconformance report of the claude-for-manufacturing plugin's NCR contract, in anthropics/claude-plugins-official.